A regulatory affairs specialist has sat through enough abstract talks about AI. Before recommending anything to her manager, she wants to read about named organizations in her field that have actually used it.

Four are featured in Anthropic's Enterprise AI Transformation Guide for Life Sciences: Bluenote, Biomni, FutureHouse, and Novo Nordisk. The guide shares how teams at each put AI to work "to drive better scientific and regulatory outcomes," a description that is Anthropic's own and that includes her side of the business as well as the science.

She will find these examples in the same guide that identifies high-impact use cases across R&D, clinical development, regulatory affairs, and commercial functions, and that explains how to build business cases. The guide's opening chapter, "The AI imperative for life sciences," links to each of the four names.